Which documentation the `claude-api` skill loads depends on the files in your project. This Agent Skill, which holds Claude API reference material, detects the language automatically: for example, `requirements.txt` indicates Python, `tsconfig.json` indicates TypeScript, and `go.mod` indicates Go. If several languages are present, Claude asks which one applies. Rust, Swift and C++ are unsupported, and for them the skill provides cURL/raw HTTP examples.